A company that makes audio-guide scripts for museums has brought in a contractor to register each museum with Anthropic as a separate customer, using a credential tied to his own account. He asks what access the company must grant him.

He is creating user profiles, the per-customer records made with `POST /v1/user_profiles` on Claude Platform. When a credential that creates or manages user profiles belongs to a person, that person needs one of four roles in the organization:

- developer
- admin
- owner
- primary owner

The developer role is therefore enough for the contractor. His credential is an access token with the `workspace:developer` scope for the organization that serves the museums, and he doesn't need an Admin API key. Sending an existing user profile ID asks less: any credential from that organization that can call the Messages API works.